**The exemption is independent of the terms**

The data retention exemption on Claude Platform lets an organization that already has Legacy zero data retention use supported Covered Models, the models that require data retention, under it. Eligible organizations marked **Internal use** get the exemption whether the company accepts the Enterprise Frontier Safeguards (EFS) terms or leaves them alone. Those terms are needed for EFS, which is in beta, and for Enterprise Data Controls. An approved company with no use for either one can skip them, and the option to accept later stays open.